**Q: My extraction job asks for JSON in the prompt and hopes for the best. Does the Claude Messages API take an actual schema for the response?**

It does, through structured outputs, the feature for getting a response that follows a JSON schema. Put the schema in `output_config.format`, with `type` set to `json_schema` and the schema itself under `schema`. This fragment of a request asks for an object with one required string, `city`, and no other properties:

```json
{
  "output_config": {
    "format": {
      "type": "json_schema",
      "schema": {
        "type": "object",
        "properties": { "city": { "type": "string" } },
        "required": ["city"],
        "additionalProperties": false
      }
    }
  }
}
```

Read the JSON from the response's last `text` block when `stop_reason` is `end_turn`. With another stop reason, the JSON can be missing or incomplete.